A used-car dealer's agent on `claude-opus-5-6` announced a clean vehicle history while the history lookup was still in progress. The words came from a seller's listing that another tool had fetched.

The lookup uses async tools on the Claude Messages API: its call first gets a `tool_result` with `status: "running"`, and the report follows later. During that time, Claude sometimes takes other text for the call's result, by two routes. One is text in another tool's output, as happened here, which the API can't prevent. The other is outside text in a `user` message, such as a message that the application relays or a log that a user pastes. The second route stays open even when the application sends results only in `tool_result` blocks. The dealer's payment function should therefore confirm the history check in its own records.